**How to remove a group's plugin setting with the Python SDK**

This procedure applies to organization-owned plugins in a Claude Enterprise organization. It uses the Plugins API with an Enterprise Admin API key that has the `write:plugins` scope.

1. Find the group's `rbac_group_` ID. Group IDs come from `GET /v1/organizations/rbac_groups`, which uses the `read:rbac_groups` scope.

2. Call `remove`. The target, meaning the group whose setting is removed, is the positional argument, and the plugin is named with the `plugin_id` keyword.

```python
client = anthropic.Anthropic()

removed_setting = client.organization.plugins.installation_settings.remove(
    "rbac_group_01F3xQqQzXyWvUtSrQpOnMlK",
    plugin_id="plugin_01Hq3vX8kZcN2mB7pR4tY9wL",
)

print(f"plugin_id: {removed_setting.plugin_id}")
```

3. Read the response. It has no `id`. The pair of `plugin_id` and `target`, called the composite key, identifies what was deleted.

```json
{
  "type": "plugin_installation_setting_deleted",
  "plugin_id": "plugin_01Hq3vX8kZcN2mB7pR4tY9wL",
  "target": { "type": "rbac_group", "rbac_group_id": "rbac_group_01F3xQqQzXyWvUtSrQpOnMlK" }
}
```

Had the call removed the organization-wide setting, `target` would be `{"type": "organization"}`.

4. Work out what the group's members now have. With their group's setting gone, the organization-wide value applies to them, or the setting of another group in which they are members.

5. Expect `404` when there is nothing to remove. A group with no setting of its own for this plugin produces that status, so repeating the call after a successful removal returns `404`. The `organization` target behaves the same way for a plugin that is already inheriting its marketplace's default installation setting.